# Worked example: asynchronous batch listing with error handling in the Anthropic Java SDK

A dashboard service needs to print every message batch from the Claude API with the asynchronous client of the Anthropic Java SDK, and to report whether the listing finished or failed.

The list call returns a future of the first page. Here `client` is an `AnthropicClient`, and output uses JDK 25's `IO.println`:

```java
CompletableFuture<BatchListPageAsync> pageFuture = client.async().messages().batches().list();
```

When the page arrives, its `autoPager()` returns an `AsyncStreamResponse` (from `com.anthropic.core.http`), and `subscribe` consumes it. A lambda such as `batch -> { IO.println(batch); }` handles items. To react to the end of the stream as well, the service passes an `AsyncStreamResponse.Handler<>` with two overrides:

```java
pageFuture.thenAccept(page -> page.autoPager().subscribe(new AsyncStreamResponse.Handler<>() {
    @Override
    public void onNext(MessageBatch batch) {
        IO.println(batch);
    }

    @Override
    public void onComplete(Optional<Throwable> error) {
        if (error.isPresent()) {
            IO.println("Something went wrong!");
            throw new RuntimeException(error.get());
        } else {
            IO.println("No more!");
        }
    }
}));
```

`onNext` receives each `MessageBatch`, and `onComplete` receives an `Optional<Throwable>` that holds a value when the stream failed. The futures alternative keeps the lambda and chains `.onCompleteFuture().whenComplete((unused, error) -> ...)` after `subscribe(...)`, where a non-null `error` signals failure.

Retry behavior shapes when a failure surfaces. An `x-should-retry` response header of `true` or `false` settles whether the SDK tries a request again, taking priority over the HTTP status. The gap between attempts lasts as long as `retry-after` specifies, or follows a short exponential backoff.